`auth.server/authorizer@v2` replaces `auth.server/authorizer@v1` in self-hosted Claude Managed Agents 0.20.0 for deployments where your own authorization service controls access in place of the built-in roles. Make the change in the new release's settings, which are under `server.config` on Kubernetes. Release 0.20.0 doesn't start with `@v1`, while the old release accepts only `@v1`. If your service or its proxy checks the `X-Cma-Extension-Interface` header, have it accept both versions before upgrading the servers.